Every build has passed for days, and a QA lead is pleased until she notices that the runs are executing fewer tests than they did last week. She asks whether this counts as a problem when nothing is red.

An example incident entry in the `lessons.md` template of Anthropic's On-Call Kit says it does: a green pipeline with a shrinking executed-test set is a coverage incident, not a quiet day. Tests that should run can be skipped silently while the pipeline passes. In the example, tagged `#test-failures`, a loader's read-mode flag flipped and dual-read mode surfaced 44 stale rules from a secondary store. A human approved reverting the flag, a teammate executed it, and the executed count recovered in ~20 min. The example ends by noting that the sitrep now tracks executed-count.